A developer of a security-log triage bot added the `server-side-fallback-2026-07-01` header to every Claude API call, yet declined requests still come back declined. One of the bot's tools also calls Claude on its own, and those inner calls never switch models either.

Both symptoms follow from the rules of server-side fallback, the beta that retries a refused request on another model. The header does nothing by itself, so a request needs the `fallbacks` field before any retry can happen. That field applies to a single request, and model calls made inside your tools do not inherit it.

The trigger is also narrow: only a safety classifier's refusal starts a fallback. The triage bot should put `fallbacks` in the main request and add it, along with the header, to each request that its tools send.